Imagine a docs server at `docs-mcp.example.corp` on port 8080 and a search server at `10.0.12.7` on port 9000, both to be reached through a Claude Enterprise MCP tunnel installed with Helm. Each gets a label built from lowercase letters, digits, and hyphens, paired with a pathless `scheme://host:port` address:

```yaml
gateway:
  config:
    routes:
      docs: http://docs-mcp.example.corp:8080
      search: http://10.0.12.7:9000
```

A tunnel stack can't go without such pairs, because at least one is required. They are called routes, and `values.yaml` keeps them under `gateway.config.routes`.